# Decision guide: which message carries which Claude Fable 5.1 prompt fix

Three prompt fixes for Claude Fable 5.1 each have a recommended position in the request. Choose by symptom.

| Symptom | When it applies | Where the text goes |
|---|---|---|
| Answers from memory when a search tool is available | `low` effort | System prompt |
| Whole files rewritten for small changes | File-editing work | Appended to the system prompt or the first user message |
| Long thinking before a long deliverable | `xhigh` or `max` effort | Appended to the end of the user message |

**Search nudge.** Explain that recognizing a name differs from knowing its current state. Names the model does not confidently recognize, and names from fast-moving areas such as AI models and developer tools, should be searched before answering. At least one query must contain the name as the user wrote it, and partial background is no reason to skip the search.

**Edit instruction.** Ask the model to minimize the tokens spent on edits and to edit surgically when the end result is unaffected. Claude Fable 5.1 then behaves like Claude Fable 5 on small and medium changes.

**Output-limit note.** This note contains a value specific to the request. It opens like this, with `[max_tokens]` replaced by the request's actual `max_tokens` value, for example 64,000:

```text
Everything produced in one reply, including any reasoning or drafting done before the reply, counts toward a single limit of about [max_tokens] tokens.
```

The rest tells the model to spend its reasoning on understanding the request, checking inputs and settling structure, and not to compose the deliverable once as reasoning and again as the reply. On prose and code requests, the note makes Claude Fable 5.1's thinking much shorter.